**Telling Claude Code exactly where a bug occurs**

Exact versions define the setting of a bug: operating system, Node.js, npm, framework and database, plus version ranges for the key dependencies. A sample login failure is reported this way, with entries such as Express.js v4.18.2, PostgreSQL 15.3 and `jsonwebtoken: ^9.0.2`. These details make up the "Environment information" part of the content-rich debugging prompt example for Claude Code in Anthropic's guide "Scaling agentic coding across your organization".